Stopping, snoozing, or dismissing and carrying on are the choices a Claude user has when a nudge about daily time shows up. Claude displays that nudge once the day's use hits the amount the user picked earlier, and it does not lock anyone out. The message comes from the break reminder setting, which Free, Pro, Max, and Ultra plans include as a beta feature.